`IMeetingAICompanionController`, in the Zoom Meeting SDK for Windows, exposes three helpers, each through its own getter. The Zoom plugin in Anthropic's knowledge-work-plugins repository lists them with their status. One is deprecated and two are current.

| Helper | Getter | Status | Purpose |
|---|---|---|---|
| `IMeetingSmartSummaryHelper` | `GetMeetingSmartSummaryHelper()` | Deprecated | Legacy smart summary API |
| `IMeetingAICompanionSmartSummaryHelper` | `GetMeetingAICompanionSmartSummaryHelper()` | Current | AI-powered meeting summaries |
| `IMeetingAICompanionQueryHelper` | `GetMeetingAICompanionQueryHelper()` | Current | AI Q&A about meeting content |

The two summary helpers have similar names, and the one without `AICompanion` in its name is the deprecated one.